With a new baby and a new job, Ingrid no longer has time for her role in the Model Context Protocol (MCP) project. Her plan so far is to stop answering notifications and hope that nobody minds, though she still has unfinished work assigned to her.

There is a defined way out. SEP-2148, the MCP Contributor Ladder (created 2026-01-15, status Final, preserved as a historical record), lets contributors step down for any reason and calls doing so normal and healthy. The process has three steps. First, Ingrid notifies the relevant leadership, which is a Working Group (WG) Lead, Interest Group (IG) Facilitator, Maintainer or Core Maintainer as appropriate. Second, she helps transition any ongoing work. Third, she moves to emeritus status, in which she is recognized for past contributions and has no ongoing responsibilities or privileges.